`AnthropicClientImpl` and `AnthropicClientAsyncImpl` are the classes to construct when giving the Anthropic Java SDK a customized `OkHttpClient`. Constructing one of them is the last of three steps. First, change the project's dependency from `anthropic-java` to `anthropic-java-core`. Second, copy the `OkHttpClient` class out of `anthropic-java-client-okhttp` into the project's own code and modify it. Try the SDK's available network options before doing any of this.